**Q: Two different errors from `@Claude !fast` today, one about the session and one about who's allowed. What do I do with each?**

For Claude Tag's fast mode command in Slack, those replies have separate fixes.

`Fast mode isn't available for this session.` means you should run the command again in a new thread, since each thread has its own session. If Claude gives the same reply in the new thread, fast mode isn't available in that channel.

`Only a workspace member who can use Claude here can change fast mode.` is about the sender. Ask a full member of the workspace who can message Claude in that channel to run the command for you.